**Worked example: a suspicious Claude Enterprise account and no API key**

An owner of a Claude Enterprise organization learns on a Friday that Jane's account may be compromised. The team wants to investigate before deciding whether to remove her, which is a case for signing her out everywhere while she remains a member.

The programmatic route is the Admin API's beta endpoint `POST /v1/organizations/users/{user_id}/sign_out`, which needs an Enterprise Admin API key with the `write:members` scope. Nobody has created one. The owner therefore goes to claude.ai organization settings, opens the Members page and selects **Sign out everywhere** for Jane. The action matches the endpoint in what it ends: her sessions, trusted devices and OAuth tokens, and it removes the same push-notification registrations. Had the suspect account been the owner's own, this action would be unavailable, and the owner would sign out their sessions from account settings in claude.ai.

Jane is still able to sign in. Because the organization requires single sign-on, the team disables her account in the identity provider. That halts new sign-ins, and she continues to show up in the member list during the investigation.

Afterward, the primary owner creates a key with both `read:members` and `write:members`, ready for the next incident. It works only in this organization, and a linked organization would need its own. A quick Python SDK test lists members through `GET /v1/organizations/users`, newest first:

```python
import anthropic

client = anthropic.Anthropic()

for user in client.organization.users.list(limit=20):
    print(f"{user.id}: {user.email} ({user.role})")
```